OpenLens gives Claude a set of tools for retrieving data on a brand's visibility, meaning how the brand appears in AI-generated answers. As named on the plugin's Claude marketplace page, they include `get_mentions`, `get_citations`, `get_topic_visibility`, `get_prompt_performance`, `get_prompt_results`, `get_attribute_breakdown`, and `get_engine_patterns`. Each of these seven names starts with the `get_` prefix.